`RTMS_EVENT_TYPE` is the Zoom RTMS enum that numbers events, with 0 `UNDEFINED` as the default. The RTMS data-types reference in the partner-built Zoom plugin for Claude gives its other values as 1 `FIRST_PACKET_TIMESTAMP`, 2 `ACTIVE_SPEAKER_CHANGE`, 3 `PARTICIPANT_JOIN`, 4 `PARTICIPANT_LEAVE`, 5 `SHARING_START`, 6 `SHARING_STOP`, 7 `MEDIA_CONNECTION_INTERRUPTED`, 8 `PARTICIPANT_VIDEO_ON` and 9 `PARTICIPANT_VIDEO_OFF`. The last two mean that a participant's camera was turned on or turned off.